Before connecting a new chatbot to one of his company's Anthropic Workspaces, an application developer checks two things: whether requests must carry anything specific to that Workspace, and what labels his colleagues have put on it.

Both are readable through the `anthropic_beta_workspaces` data source in the public beta Anthropic Terraform provider. `user_profile_id` is the ID of the user profile attached to the Workspace, or null if it has none. If it has a value, every inference request through that Workspace must name that profile. The labels are in `tags`, a map of user-defined string key-value pairs whose keys may not begin with `anthropic`.

```hcl
data "anthropic_beta_workspaces" "chat" {
  ids = [var.workspace_id]
}

output "profile" {
  value = data.anthropic_beta_workspaces.chat.items[0].user_profile_id
}

output "tags" {
  value = data.anthropic_beta_workspaces.chat.items[0].tags
}
```